**Does Terraform notice on its own if a resource from the `anthropics/anthropic` provider gets changed by some other tool? I assumed I'd be alerted.**

To find out, you need to run a check yourself. A change made outside Terraform to a resource that the Anthropic Terraform provider manages is called drift, and the way to catch it is to run this command on a schedule:

```bash
terraform plan
```

Put `terraform plan -refresh-only` on the same schedule as well. It shows a federation rule that someone enabled in another workspace, though only when no `terraform apply` has run since that change was made.